**Few-shot learning in Text to SQL with Claude**

Few-shot learning is a prompting technique that gives the model concrete input-output pairs showing the task. The Claude Cookbook guide "Text to SQL with Claude" (published September 23, 2024) uses it to improve a basic prompt that held only instructions, a database schema and the user's question. Each added example pairs a natural language question with the SQL that answers it:

```
User: Who is the oldest employee?
SQL: SELECT name, age FROM employees ORDER BY age DESC LIMIT 1;
```

The guide, whose Python code calls `claude-sonnet-5-5` through the Claude API, says examples can make SQL generation more accurate and consistent, especially for more complex queries.